**Why Claude Code refuses to remove a hook-created worktree mid-session**

Suppose your `WorktreeCreate` hook replaced Claude Code's default git behavior and produced the working copy for the current session. You tell Claude to exit the worktree and delete it, and the tool call is refused. This is the normal result for worktrees made by a hook. The removal tool, `ExitWorktree`, declines them unless Claude includes `discard_changes: true` in the call.